Boris Cherny is credited as the author of a plugin that reviews pull requests by launching several agents in parallel and scoring each issue they find for confidence. Version 1.0.0 is the number given in its README. The plugin provides the `/code-review` command and is published in Anthropic's claude-plugins-official repository as the Code Review Plugin.